Autocomplete made the port look easy. An auto parts store was moving its Claude-written fitment notes from live calls to a bulk job in Java, and the developer copied each old setting for which the editor suggested a method.

That shortcut is unsafe with the Message Batches API. A request inside a batch can't set any of these four:

- `stream`
- `speed`
- `fallbacks`
- `max_tokens: 0`

The restriction holds even where the Java SDK's builder has the method, so code that compiles is no proof that a setting is permitted. The developer should remove those settings and keep the batch request to what is allowed:

```java
BatchCreateParams.Request.Params.builder()
    .model("claude-opus-5-6")
    .maxTokens(16000L)
    .addUserMessage("Write a fitment note for this brake pad set")
    .build();
```

Most other Messages API features, including vision, tools and caching, work in a batch.